On a marina-management vendor's single server, two container projects were started from the same folder, and both need to go down at once after a suspected break-in. They run the Docker Compose stack for an MCP tunnel in Claude Enterprise that reaches the berth-reservation system.

The stop happens as soon as the Owner has archived the tunnel and never earlier, because an attacker's tunnel client could otherwise be the only one connected. In the install's deployment directory, the engineer runs:

```bash
docker compose down -t 0
```

Every other project from that directory is stopped by name:

```bash
docker compose -p <name> down -t 0
```

Running `docker compose ls -a` shows which other projects exist. These stop commands cut open calls. If the saved log files haven't yet been copied to a safe system, the engineer copies them now.